Request headers on a Claude custom connector carry a fixed credential, such as an API key or bearer token, to an MCP server that uses one in place of OAuth. You add them in the **Add custom connector** dialog. Claude stores each header value securely and sends it with every request to the server, and the value isn't displayed again once you save. The feature is available on the Free, Pro, Max, Ultra, Team, and Enterprise plans.